Two colleagues at an accounting firm bring different needs to Claude. Wei has six connected services and uses every one of them often. Amara's month-end chat depends on one particular service, which has to work each time she asks.

Both should choose **Always available** in Claude's Tool access setting, which controls how connectors (connected services) load into a conversation. That mode is the recommendation in two situations: fewer than 10 connectors that are all used frequently, which is Wei's case, and a specific connector that needs to work every time without fail, which is Amara's.

Always available loads all connectors when the conversation starts, at the price of more conversation space upfront. Each of them sets it through the chat's "+" button, then "Connectors," then "Tool access," and the selection holds only for that conversation.